**A removed host that stays open until restart**

Suppose an administrator removes a host from the permitted list in the Enterprise Admin Console or on a bootstrap server, and also changes a setting that requires Claude Desktop on third-party (3P) to restart. Claude keeps access to that host until the restart happens, because the updated list is applied only then. On versions older than 20.3155.0, the delay applies to any list update from the console or a bootstrap server, even with no other change. The affected key is `allowedEgressHosts`.